**Where an email goes after Claude reads it from a personal account**

Suppose a person on the Max plan asks Claude about a message in their Outlook.com inbox. The original message stays in their Microsoft account, while whatever Claude retrieved is now part of the chat. If the chat is stored, the results of the tool calls are retained with it. Files behave the same way under Claude's Microsoft 365 connector for personal Microsoft accounts, an option on Free, Pro, Max, and Ultra plans.